The developer of a language tutoring chatbot rewrites the system prompt on every turn to insert the student's latest lesson score. The full history, including the model's thinking blocks, goes back with each Messages API request. This worked on Claude Opus 5.5, but on Claude Opus 5.6 later turns return a 400 error that says "bound to a different conversation".

The error comes from a consistency check. When a thinking block is sent back, the API verifies that the system prompt, the tools, and the messages before that block haven't changed. On Claude Opus 5.6, a request that fails this check returns the 400 error by default, even though an identical request might succeed on Claude Opus 5.5.

Rewriting the system prompt mid-conversation is such a change. Before switching models, the developer should look for any code that edits the system prompt, tools, or earlier messages of a running conversation.